**Claude Code worked fine for weeks on Claude Models on Google Cloud (Anthropic managed), and this morning I got `Google Cloud credentials expired or invalid`. It says to refresh my Google Cloud credentials. How, exactly?**

When the message asks for a refresh, redo the credentials step of the setup, which creates Application Default Credentials.

If you sign in with a Google account, run the command below and pick the account that holds `roles/claude.user` on the project:

```bash
gcloud auth application-default login
```

Make sure `GOOGLE_APPLICATION_CREDENTIALS` is unset in this case, because Claude Code otherwise uses the file that variable names and ignores what the command saves.

If Claude Code runs with a service account key file, switch to a new key, and point `GOOGLE_APPLICATION_CREDENTIALS` at its path in the shell or CI job.